**Q: Which flag in the tool definition marks a tool as async on the Claude Messages API?**

There isn't one. Nothing in a tool's definition makes it async. Your application decides for each call, by answering with a `tool_result` whose `status` is `"running"` and sending the real outcome later. That leaves you several workable policies. You can answer every call of a slow tool as running. You can give the tool a few seconds and send a running result only if it hasn't finished. Or you can let Claude decide through an input that you define on your own tool, such as `run_in_background`, which your code reads. Whichever you choose, declare the wait tool (`wait_20261101`) in `tools` from the first request.